**We already run Claude Fable 5 with a Claude Sonnet 5 helper for big web data-gathering jobs. Is there a simpler setup worth testing against it?**

Try Claude Fable 5 by itself with the effort level set to `low`. Anthropic measured both setups on DeepWideSearch, a benchmark of 220 questions spanning 15 domains. Every question there combines collecting many rows of data with multi-hop retrieval, where one search result leads to the next search. With 3 runs per configuration, Claude Fable 5 at `low` effort matched an orchestrator setup, in which a lead model delegates work to a Claude Sonnet 5 worker, and it cost 29% less. The runs date from August 2, 2026, except the single-worker team point, which ran July 26 to 27, 2026.